# Decision guide: is your model, request, and audience covered by Linked billing?

Linked billing moves the cost of Claude usage in your product to each customer's own Claude organization. Work through these checks in order.

**Is your model supported?** Continue if its ID appears here:

| Family | Model IDs |
|---|---|
| Opus | `claude-opus-4-5-20251101`, `claude-opus-4-6`, `claude-opus-4-7`, `claude-opus-4-8`, `claude-opus-5`, `claude-opus-5-5`, `claude-opus-5-6` |
| Sonnet | `claude-sonnet-4-6`, `claude-sonnet-5`, `claude-sonnet-5-5`, `claude-sonnet-5-6` |
| Haiku | `claude-haiku-4-5-20251001`, `claude-haiku-5-5` |
| Mythos | `claude-mythos-preview`, `claude-mythos-5`, `claude-mythos-5-1`, `claude-mythos-5-2` |
| Fable | `claude-fable-5`, `claude-fable-5-1`, `claude-fable-5-2` |

**Does this Claude API request send `billing_policy`?** If so, it needs the beta header `user-profiles-billing-2026-10-01`. Requests that omit `billing_policy` don't need that header.

**Can you tolerate change?** The feature is in beta and relies on Claude Platform OAuth, a prerelease Beta Service. Its endpoints, parameters, and behavior can change during the beta, and it might not suit production use.

**Has the one-time Claude Console setup been done?** No customer can link before it. The setup leaves your app with a client ID, client authentication, an operator service account (the non-human account that your back end uses to bill linked customers), a default workspace, and your choice about getting refresh tokens.

**Who needs to link?** If only a few trial participants do, the app's starting state can work: a new app is in testing, and people on its **Test users** list can link it. If anyone outside that list must link, publish the app so that it is live.